**Creating several test cases for one prompt**

Testing a prompt against several different inputs in the Anthropic Evaluation tool meant supplying a value for each of the prompt's variables, once per test case. This workflow appears as an expected answer among the evaluation questions in the Claude Cookbook's retrieval augmented generation (RAG) guide, published July 2, 2024, so it describes the tool as that question set captured it. The control used to create each additional case was the button labeled 'Add Test Case'.